**The Vanta connector is on Anthropic's own Claude marketplace, so does Anthropic guarantee that its tools work and will stay the same?**

No. The marketplace page for the Vanta connector plugin carries this warning: "Only use plugins from developers you trust. Anthropic does not control which tools developers make available and cannot verify that they will work as intended or that they won’t change."

In practice, the plugin's developer, not Anthropic, decides which tools are offered. Anthropic says it cannot confirm that listed tools such as `createPolicies` or `createControls` behave as intended, and it cannot confirm that they will stay as they are. The warning asks you to use the plugin only if you trust its developer.